Ten days into a complicated data request, a compliance associate at a hotel group can already tell that his team won't finish on time. He is tempted to keep trying and ask for more time only on the final day.

The advice in the dsar-response skill, part of the privacy-legal plugin in Anthropic's claude-for-legal repository, is to tell the requester early. When an extension on a Data Subject Access Request (DSAR) will be needed, the "we need more time" notice should go out well before the first deadline. The skill's reason: "Day-of extensions look bad."

An extension depends on the regime. The skill also calls for checking whether an extension mechanism exists, how much extra time it gives, and what notice the data subject must receive to invoke it.